**We already have an AGENTS.md in our repository. I was told Claude Code only reads CLAUDE.md, so do I have to duplicate it?**

Claude Code isn't limited to `CLAUDE.md`. `AGENTS.md` is a file of project instructions that you write for AI coding agents, and Claude Code can load it in place of a `CLAUDE.md`, the file that normally carries a project's conventions, common commands, and architectural context.

An `AGENTS.md` file can sit in the project root, in the `.claude/` directory, or in any other directory.